**What is the Carta Investors plugin for Claude, and is it read-only?**

Carta Investors is a plugin listed on the Claude marketplace, and it is not read-only. Its listing describes the skills as write-capable, meaning that they can update investor data as well as query it. The listed areas include investor data, performance benchmarks, regulatory reporting, AGM (annual general meeting) deck generation and brand extraction, and the listing says there is more beyond those. The plugin does this work via the Carta MCP server. Among the skills it includes are carta-agm-deck-builder, carta-audit, carta-brand-extraction, carta-closings-companion, carta-co-investors and carta-consolidating-financial-reports.